**Q: 403 `linked_billing_required` from the Claude Messages API. Fix?**

Bill the request to a customer. This code means your organization can only send requests that are billed to a customer through Linked billing, and this request doesn't qualify for one of two reasons: it bills no user profile at all, or it bills a user profile that is linked to your organization itself.

Make two changes to the `POST /v1/messages` call:

1. Set `billing_policy.bill_to` to `"user_profile"`.
2. Put the ID of the customer's user profile in the `anthropic-user-profile-id` header.

Both parts matter. If you set `bill_to` to `"user_profile"` but name no profile, the API rejects the request with a different code, `user_profile_required` (HTTP 400).